Three regional branches of an insurance brokerage run the same claims-intake assistant. One uses Claude Models on Google Cloud (Anthropic managed), one uses Claude Models on Google Cloud (Google managed), and one uses Microsoft Foundry (hosted on Anthropic). The shared engineering team wants each long claim chat boiled down to a summary when an adjuster takes over, and it would rather not keep three compatibility tables.

On-demand compaction fits, and one table is enough. It is in beta through the Messages API on all three platforms, and the list of supported models is identical across them. The application sends the conversation with `"compaction": {"type": "summarize"}` and the `compact-2026-09-04` beta header. Claude returns a `compaction` block, a readable summary with a signature, which then replaces the summarized messages. Microsoft Foundry (hosted on Azure) is a separate case with a shorter model list.